Three developers start next Monday at a fintech company, and their engineering manager, Hiro, is updating the list of first-week tasks. It covers accounts, laptops and a code tour, but says nothing about how the team works with its AI coding tool.

Anthropic's guide "Scaling agentic coding across your organization" recommends adding one item to onboarding checklists: reviewing and understanding the project's CLAUDE.md file. CLAUDE.md files are special files that Claude automatically pulls into context when starting a new conversation in Claude Code, and teams use them to document things like coding standards and environment setup.

The guide's reasoning is that new team members should understand not just the codebase but also how Claude Code should be used within the project. Hiro adds reading the project's CLAUDE.md to the checklist, next to the code tour.